**Sending fields that have no `ant` flag**

Some nested fields in a Claude API request have no corresponding flag in the `ant` CLI. They can still be sent by writing the whole body in JSON or YAML and feeding it through standard input, because all of that body's fields go out with the request. If a field is set both there and by a flag, the flag's value wins when the two are merged. The body supplied this way is called a stdin document.